**Setting `served_version_id` pins the plugin**

In the Plugins API, `served_version_id` names the plugin version that members are served. Setting it to an earlier version, as a rollback after a content scan withholds the plugin, has a lasting side effect: the plugin becomes pinned, and the pin is permanent. A pinned plugin serves a fixed version only when someone chooses that version. Uploading the corrected files is therefore not enough, and you must also set `served_version_id` to the new version once its scan reads `pass` or `warn`.